# Design note: growing a Claude Agent SDK prototype into a service

**Context.** Our prototype is a short script built on the Claude Agent SDK that runs one prompt against a local folder. This note maps what we need next to the SDK feature that provides it. It applies to both the Python and TypeScript SDKs.

**Control.** We treat capability and oversight as two decisions. Tools determine what the agent can do. Permission modes determine how much a human oversees it. The SDK's permissions feature governs what the agent may do and when it needs approval. Because the active permission mode is evaluated along with our allow and deny rules, in an order that is fixed, we will specify the mode and the rules together.

**Extension points.**

| Requirement | Feature |
| - | - |
| Require approval for certain actions | Permissions |
| Run our own code before or after a tool call | Hooks |
| Carry context across several turns with a user | Sessions |
| Reach a database, a browser, an API or another external system | MCP servers |

Hooks suit logic tied to the moment of a tool call. Sessions turn a single request into a multi-turn agent. MCP servers, configured through the `mcpServers` option in TypeScript, connect the agent to systems outside the project folder.

**Hosting.** The agent isn't confined to a developer's machine. SDK agents can be deployed to Docker, to the cloud and into CI/CD. We still have to choose among these three targets.